The editor of a neighborhood newsletter tool asks its developer a plain question: does the text the app drafts bear any mark showing that Claude wrote it? The app calls Claude Sonnet 4.6 with a custom `top_p` for event blurbs and Claude Opus 4.7 for feature stories.

The relevant feature is Anthropic's text watermark. According to the November 3, 2026 release notes, text generated by Claude Mythos 5, Claude Opus 4.7, and Claude Sonnet 4.6 carried it on the platforms listed in the article "How Claude marks AI-generated content". One exception applied: on Claude Sonnet 4.6, text from a request that set `temperature`, `top_p`, or `top_k` to a non-default value might not carry the watermark. On a listed platform, then, the feature stories carried it, while the blurbs might not.